A cost calculation that reads only top-level `usage` totals can miss tokens on Claude API requests that turn on the advisor tool (beta) or compaction. With Claude Opus 5.5 consulting a Claude Fable 5.1 advisor, for instance, each `advisor_message` entry has to be charged at Claude Fable 5.1's rates, because that is the advisor model. The place to add up tokens for these requests is `usage.iterations`.